**Briefing: auditing and data work in the Cirra AI Salesforce Admin plugin**

*Components.* The Claude marketplace listing for Cirra AI Salesforce Admin, a Salesforce admin plugin, names six skills and one hook. The skills are sf-apex, sf-audit, sf-cms, sf-data, sf-diagram and sf-experience-cloud. The hook is PreToolUse, and it runs before a tool call is made. This briefing covers sf-audit and sf-data.

*Auditing with sf-audit.* This skill audits a Salesforce org. The domains it covers include Apex, Flows, LWC, the data model and permissions, among others. The volume of output depends on the type of scan: the listing says that a full scan can produce 15 documents, whereas a scoped scan returns a narrower report.

*Working on records with sf-data.* The listing calls this skill a Salesforce data and SOQL expert. It executes SOQL queries, and a query can be given to it either in natural language or as raw SOQL. It also builds optimized queries with selectivity analysis. Its abilities go beyond reading, since it can insert, update, upsert and delete records and can merge duplicate groups.

*How the two differ.* The data model is one of the domains that sf-audit examines and reports on. Querying and changing the records themselves is the job of sf-data.